**Pre-built Anthropic skills**

Pre-built Anthropic skills for Claude Managed Agents (beta) cover common document tasks: PowerPoint, Excel, Word and PDF. A skill is a reusable resource that gives the agent domain expertise, and the pre-built ones are referenced by name. An entry in the agent's `skills` array for the Excel skill looks like this:

```json
{ "type": "anthropic", "skill_id": "xlsx" }
```